**Release checklist: MCP connector servers added mid-conversation (Claude Messages API, beta)**

Use this list before shipping code that attaches an MCP connector server to a conversation that is already underway.

**Headers**
- The request carries `inline-tools-2026-09-15`.
- It also carries exactly one MCP header, either `mcp-client-2026-09-15` or `mcp-client-2026-11-21`.
- Someone has verified that the platform you deploy on accepts that MCP header.

**Request body**
- The server is described in `mcp_servers`, the same way as for any MCP connector request.
- The `tools` array is untouched.
- A message with the `system` role has been appended, and its `tool_addition` block defines the toolset:

```json
{"role": "system", "content": [{"type": "tool_addition", "tool": {"type": "tool_definition", "definition": {"type": "mcp_toolset", "mcp_server_name": "calendar"}}}]}
```

- The value of `mcp_server_name` refers to the server listed in `mcp_servers`.

**Response handling**
- The parser expects leading `mcp_tool_listing` blocks. The API returns one for each server whose tool list it fetched, with the fields `mcp_server_name` and `tools`.
- No code path assumes that `content[0]` holds text. Every block is dispatched on its `type`.

**Later turns**
- The assistant message is returned to the API unmodified, with its `mcp_tool_listing` block intact.
- Both beta headers are still sent on follow-up requests, not just on the request that added the server.
- With those two conditions met, the API reuses the listed tools instead of contacting the server for its list again.

**Data terms**
- The team knows that any request using the MCP connector keeps the MCP connector's data retention terms, including requests where the toolset was added through a system message.